**So I connected our authorization server to Claude Tag last week, and now I want to go back and adjust it. Where does it live after setup?**

After you connect a system under **Federated agent access**, the connection also shows up as a connector. Open `claude.ai/admin-settings/claude-tag`, go to **Claude's access**, and select the **Claude's connectors** tab. You manage Claude Tag's federated connections from there, whether they are gateways, AWS roles, Google Cloud identities, or authorization servers.

From the connector you can edit the connection's allowed hosts, choose where it applies, and see which bundle holds it. Deleting the connection is done by opening that bundle from the **Bundles** tab.